**`agent_id`, `iss`, and `sub` in verification rules**

`agent_id` is what a service that verifies agent tokens should match when self-hosted Claude Managed Agents is upgraded from 0.17.0 or earlier. Add a match on `iss` if the service trusts several issuers. Avoid relying on `sub`: its format changes, and a deny rule written for the old format stops applying without any notice. Where `sub` is unavoidable, match both its current value and the new format, which ends with `/issuers/<tenant>/agent/<agent-id>`. The `<tenant>` part is normally `default`.